How far back can an organization look in its activity history on Claude Platform? Two boundaries apply. Recorded activities are kept for 6 years, and ordinary activity only exists from the moment the organization first switched the API on, since nothing from before that point gets filled in afterward. Organizations enrolled in Access Transparency have an exception, because their Access Transparency events are captured even during periods when the API is off. These rules describe the Activity Feed of the Compliance API.